**Q: Claude Code's JSON output gives me all this metadata. How do I pull out just the answer in bash?**

Pipe it through a JSON parser such as jq. For the text answer from `claude -p --output-format json`, select the `result` field, where `-r` prints the raw string without quotes:

```bash
claude -p "Summarize this project" --output-format json | jq -r '.result'
```

For a run that used `--json-schema` to request a specific shape, select `structured_output`:

```bash
claude -p "Extract function names from auth.py" \
  --output-format json \
  --json-schema '{"type":"object","properties":{"functions":{"type":"array","items":{"type":"string"}}},"required":["functions"]}' \
| jq '.structured_output'
```

In a real script, check `is_error` before trusting `result`, and make sure `structured_output` is present, since it is missing when a run ends without valid structured output.